Limiting Claude's searches to a company blog and one other site takes a list of bare domains, written with no scheme and, where wanted, with a path attached. That list goes in `allowed_domains` on the Claude API web search tool:

```json
{
  "type": "web_search_20250305",
  "name": "web_search",
  "allowed_domains": ["example.com/blog", "trusteddomain.org"]
}
```

The opposite goal, keeping certain domains out of the results, uses `blocked_domains` with entries in the same format. The two lists cannot be combined; the API responds with a 400 error when both are present.